`setup`, the setup component of the Claude Enterprise MCP tunnel stack, makes an outbound connection to `api.anthropic.com` on TCP port 443. It uses that connection during each run with a setup token. The first run is not the only one that counts: a later replacement of the CA (certificate authority) also needs the same access.